To stop a photo-archive agent from stalling overnight, a developer is tempted to say yes to everything it waits on. That is the wrong fix. In Claude Managed Agents (beta), an `AgentToolUse` or `AgentMcpToolUse` event whose `evaluated_permission` is `Ask` is a call paused for approval, which can happen under the `auto` permission policy. The answer should come from a person or the developer's own rule. With nobody watching the run, deny; never allow every paused call.

The Rust SDK replies with `user_tool_confirmation`, passing the call's ID and `Allow` or `Deny`. Here `approve` is the developer's function, `send` wraps `events.send`, and the arm belongs in the stream's `match`:

```rust
// Event = BetaManagedAgentsStreamSessionEvents
// Permission = BetaManagedAgentsAgentEvaluatedPermission
// Decision = BetaManagedAgentsUserToolConfirmationResult
// UserEvent = BetaManagedAgentsEventParams
Event::AgentToolUse(call) if call.evaluated_permission == Some(Permission::Ask) => {
    let decision = if approve(&call.name, &call.input) { Decision::Allow } else { Decision::Deny };
    send(UserEvent::user_tool_confirmation(&call.id, decision)).await?;
}
```

`AgentMcpToolUse` gets a matching arm.